A remote share can be rendered by the Zoom Video SDK or by the Windows app itself. Letting the SDK do it means the Canvas API: `pShareAction->getShareCanvas()->subscribeWithView(shareHwnd, ZoomVideoSDKVideoAspect_Original)`. Self-rendering means the Raw Data Pipe: `pShareAction->getSharePipe()->subscribe(ZoomVideoSDKResolution_720P, myDelegate)`. Here `pShareAction` is the `IZoomVideoSDKShareAction` from the `onUserShareStatusChanged` callback. In the Zoom plugin's example in Anthropic's knowledge-work-plugins repository, either call is made when the status is Start or Resume.

```cpp
if (status == ZoomVideoSDKShareStatus_Start || 
    status == ZoomVideoSDKShareStatus_Resume) {
```